**Writing a file URL and headers that Claude accepts from a connector**

A space in a file URL's query has to be percent-encoded before your MCP server gives the URL to Claude, as does any other character that a query can't contain, and `#` must not appear. Custom fields aren't allowed beside the URL: use only what the experimental `io.modelcontextprotocol/files` extension defines. If your storage requires request headers, name each one once and include nothing extra. Among the names that Claude refuses are `Cookie`, `Authorization`, `User-Agent`, `Date`, `Host`, and `Content-Length`. The headers go in the `headers` field of the upload or download target, the object that describes where one file goes or comes from.